Narrowing the knowledge gap between junior and senior developers is one effect that Anthropic's case study attributes to code review feedback at the level of a senior developer, which also makes reviews more educational and accessible. The feedback comes from CodeRabbit, a platform built on Claude. Its Developer Relations Lead, Aravind Putrevu, said that Claude's contextual explanations speed up how developers learn and, at the same time, proactively identify security vulnerabilities.